**Q: The phrase "isolated context" in Claude Managed Agents multiagent sessions confuses me. What's actually separated, and what isn't?**

Conversation is separated and resources are shared. Each agent runs in its own session thread, which is a context-isolated event stream with a conversation history belonging to that agent alone.

Three things are common to every agent in the session:

- the sandbox
- the filesystem
- the vault credentials

A reviewer subagent and a test-writing subagent therefore operate on the same files with the same credentials, while each keeps a separate history. Don't count on a thread to give a subagent private storage or its own credentials. Managed Agents is in beta and uses the `managed-agents-2026-04-01` header.